**Which model does code execution get billed under?**

*I grouped a Claude Enterprise Analytics API cost report by `model`, expecting code execution charges to show up under whichever model ran the code. Instead my script crashed on a null. What happened?*

Code execution is an example of cost that isn't attributed to any model; some flat fees are another. When a cost or usage report is grouped by `model`, those rows carry `model: null`, and they can carry `context_window: null` as well. Your script needs to accept null in both fields, for instance by labelling such rows "unattributed" instead of discarding them.

One date-related exception: before November 1, 2026 (UTC), some of these rows have `model: "no-model"` in place of null. Handle the two values identically.